**I saved a Claude Tag connector with a typo in the hostname and a vague name. Do I need to delete it and start over?**

There's an edit option. Open the connector's page in Claude Tag, find the credential's row in the **Access from** table, open the **⋮** menu on that row, and select **Edit** to change the credential's name or hosts. One labeling difference can trip you up: the connect form calls the host list **Allowed websites**, but in the **Edit connection** dialog, where that dialog lets you change the hosts, the field is labeled **Allowed hosts**. Correct the hostname there and rename the credential in the same dialog.